**A cause of 400 errors when calling `claude-sonnet-5-6`**

A 400 error from the Messages API after an app switches to Claude Sonnet 5.6 can come from the request's thinking configuration. That model keeps thinking, meaning its reasoning ahead of a reply, permanently on, so a request that tries to skip up-front thinking fails. The setting responsible, as Anthropic documented on December 21, 2026, is `thinking.type` with the value `between_tools`. Anthropic lists always-on thinking as a breaking change from Claude Sonnet 5.5.